**`client.beta.agents.create` for specialist subagents**

`client.beta.agents.create` is the Python SDK call that the Claude Cookbook multiagent recipe uses to define every specialist subagent as a Claude Managed Agents agent (beta). The call receives a name, a description, a model, a system prompt, a tool list and the beta list. The recipe wraps it in a helper that returns only the new agent's `id`. Here `MODEL` defaults to `claude-opus-5` and `BETAS` is `["managed-agents-2026-04-01"]`.

```python
def make_agent(name, description, system, tools):
    a = client.beta.agents.create(
        name=name,
        description=description,
        model=MODEL,
        system=system,
        tools=tools,
        betas=BETAS,
    )
    print(f"{name}: {a.id}")
    return a.id
```